**When your provider doesn't serve the classifier model you chose**

Suppose auto mode in Claude Code reports on every single retry that a model is temporarily unavailable, and the model named is one you picked yourself. The model ID may not be served by the API or cloud provider behind your session, so verify that first. When it turns out to be unserved, either switch to an ID the provider does serve or fall back to the default classifier model. Both changes go through one variable, `CLAUDE_CODE_AUTO_MODE_MODEL`: give it a new value for the first, unset it for the second.